**Sonnet 5.5 is already inexpensive, so I never set up prompt caching for it. Am I leaving much on the table?**

Probably, if your agent resembles Anthropic's coding runs. Prompt caching bills repeated context as cache reads instead of at the input price. Anthropic re-priced the recorded token counts of Claude Sonnet 5.5 on its 478-problem SWE-bench Pro subset as if every input token paid the input price. With cache reads at $0.10 USD per million tokens, the uncached cost came to 3.1 times as much at `high` effort, the default, and 2.4 times at `medium`. At the launch cache-read price of $0.20 USD, the `high` figure was 2.8 times. Each task's first request was counted as a cache write.